**`stop_details` in a support request**

`stop_details` is a field of the Claude API response, and it's one of two items that support needs for a problem with server-side fallback, the beta feature (`server-side-fallback-2026-07-01`) that retries a refused request on another model. The other item is the request ID. Send both when you ask for help. The same field is useful before you write in: reading `stop_details` together with `usage.iterations` is the way to find why a response is still a refusal.